**`anthropic.custom_tool_use` and `anthropic.mcp_tool_use` spans**

`anthropic.custom_tool_use <name>` and `anthropic.mcp_tool_use <name>` are two of the three kinds of Claude OpenTelemetry tool spans, the third being `anthropic.tool_use <name>`. The first covers a tool you defined and a Claude SDK tool runner ran, and it exists only as an SDK span, emitted inside your process. The second covers a tool from an MCP (Model Context Protocol) server, run either by the SDK's MCP helpers or by the Claude API's MCP connector. Both SDK and API tracing are in beta.